The founder of a startup is moving upmarket and keeps hearing the same question from large buyers: will the AI behind the product hold up under steady, heavy use? She looks for a company that has faced this.

Bolt offered its account in Anthropic's announcement that Claude was generally available in Microsoft Foundry. It said: "Running Claude models on Azure has given us the sustained throughput and reliability our enterprise customers expect."

Bolt named two ingredients together, saying that the combination of frontier model quality and enterprise-grade infrastructure "is what makes Bolt viable for the Fortune 500." This is Bolt's own report of its experience. A founder who wants the same arrangement can run Claude models through Microsoft Foundry with the hosted on Azure option.